**Outside counsel management in Claude Cowork**

Outside counsel management is a legal use case on Claude Academy, built for Claude Cowork and listed at 10 minutes. Outside counsel are the external law firms that a company retains. The workflow surfaces two things before a call with a firm's relationship partner: billing entries that are off-pattern, meaning they depart from the company's billing guidelines, and budget drift, meaning matters whose spend is moving away from their budgets.